Effort is the control for reducing how much Claude Fable 5.2 thinks, and prompt wording is not a substitute for it. A line such as "answer directly without deliberating" fails to stop this model from thinking when effort is `medium` or higher, even though Claude Fable 5.1 usually complied with it. When migrating, delete lines of that kind from the prompt and choose a lower effort level instead.